A developer who asks Claude several questions about one PDF through the Anthropic API would, with inline base64 data, include the encoded document in each request that needs it. Larger files make that repetition cumbersome. Repeated references and large files are the two cases that favor uploading ahead of time and sending only a file ID, which is the job of the Files API.